Turning thinking off for models that think by default became possible in Claude Code 2.1.166, for requests made via the Claude API. Third-party providers were not affected by this change and work as they did before. Any of three controls now disables thinking on such models: the per-model thinking toggle, the `--thinking disabled` flag, or setting `MAX_THINKING_TOKENS=0`.